`advisor_redacted_result` is the encrypted result variant of the advisor tool, a beta Claude Messages API feature (header `advisor-tool-2026-03-01`) in which an executor model consults a higher-intelligence advisor model. The advice sits in `encrypted_content`. All advisor models return it except Claude Opus 4.8, Claude Opus 4.7, Claude Opus 4.6, Claude Sonnet 5 and Claude Sonnet 4.6, whose advice comes as plaintext in the `text` field of an `advisor_result`.

```json
{
  "type": "advisor_tool_result",
  "tool_use_id": "srvtoolu_abc123",
  "content": {
    "type": "advisor_redacted_result",
    "encrypted_content": "EqQBCkYIBRgCIiQ5ZjE0N2M2OC0yYWIxLTRkZTktYjA3ZC1hZTUyMzkxYjhkMmU..."
  }
}
```